An analyst at a small trading desk made a checklist before choosing a data tool for Claude. She needed more than current prices: open bets, forced closures, funding, the depth of the book, past results, and ideally prediction markets as well.

She held the list against Coinversa Pulse, a Claude marketplace plugin that draws on Hyperliquid data. Its listing says it covers live positions, liquidations, open interest, funding and order-book depth. It also covers full trading history with PnL (profit and loss). The last item on her checklist is there too, since the plugin includes HIP-4 prediction and outcome markets. Every category she had written down appears in Coinversa Pulse's stated coverage, with the caveat, also stated by Coinversa, that it is market data and analytics only, not investment advice.